A customer who ends Anthropic's access to an Enterprise Frontier Safeguards (EFS) bucket on Amazon S3 by deleting its CloudFormation stack will still find the bucket policy attached afterwards. The bucket, its lifecycle rules and its KMS key also stay, and retained data stays until the customer deletes it. For the policy, this comes from `DeletionPolicy: RetainExceptOnCreate` together with `UpdateReplacePolicy: Retain`, both set on the `AWS::S3::BucketPolicy` resource named `RetentionBucketPolicy`. Read Anthropic's "Stop using your bucket" guidance before deleting the stack.